**Printing only the first few results of an Admin API list**

A script meant to show a handful of organization members can end up walking all of them, because the Anthropic Python SDK keeps requesting pages for as long as a `for` loop consumes an Admin API list call. Passing `limit=100` does not end the loop at 100 users. The cap has to go on the iteration itself, and `islice` from `itertools` provides it. The `client.beta.organization` namespace used below first shipped in `anthropic` 1.1.0 and needs an admin credential.

```python
from itertools import islice

first_ten = islice(client.beta.organization.users.list(limit=100), 10)
for user in first_ten:
    print(user.email, user.role)
```